**How can I show Claude a whole app window on my Mac instead of dragging out a region?**

Click the window. In Claude Desktop on Mac, quick entry is the feature that opens Claude from any app, and it can attach an application window as well as a dragged screenshot. Double-tap Option to open quick entry (that's the default shortcut, once you've enabled it), then click the application window you want to share. Its contents are attached to your message. Add any context or questions and send it to Claude. Window sharing depends on the macOS Screen recording permission, found in System Settings > Privacy & Security, and quick entry requires macOS 12 or later.